# Budget Request: Three Ways to Cut a $3,500 Monthly Claude Fable 5.1 Bill

Our product-listing generator consumes 200 million input tokens and 30 million output tokens each month with no prompt caching. At the Claude Fable 5.1 base rates of $10 and $50 per million tokens, that comes to $2,000 plus $1,500. The estimates below assume that token counts stay constant.

| Model | Input / output per million tokens | Monthly cost |
| :-- | :-- | :-- |
| Claude Fable 5.1 | $10 / $50 | $3,500 |
| Claude Fable 5.2 | $8 / $40 | $2,800 |
| Claude Opus 5.6 | $4 / $20 | $1,400 |
| Claude Sonnet 5.6 | $2 / $10 | $700 |
| Claude Haiku 5.5 | from $0.10 / $0.50 | from $35 |

**Option A: keep the model and use the Batch API.** Batch requests are discounted by 50%, and on Claude Fable 5.1 that applies to input and output alike. The bill would drop to $1,750.

**Option B: move to Claude Fable 5.2.** This saves $700 a month at base prices. The two Fable models match on a 1M-token context window, 128K max output, always-on adaptive thinking (the model decides how much to think), a default `effort` of `high` and a June 2026 reliable knowledge cutoff.

**Option C: move to Opus, Sonnet or Haiku.** Claude Fable 5.1 is the most expensive row in the table, yet all five models offer the same 1M context and 128K max output, so our prompts would fit any of them. The Claude Haiku 5.5 figure is a starting price and should be read as a lower bound.

**Request.** We ask for two weeks of engineering time to try Option A and to compare listing quality under Options B and C.